# Threat model: what a platform must guard when customers bring EFS keys

**Scope.** A company on Claude Platform registers encryption keys that its customers create for Enterprise Frontier Safeguards (EFS), then links a workspace to each customer's user profile. Three risks fall on the company.

**Risk 1: a key that someone else owns.** Anthropic performs no ownership check, and whoever owns the key controls how the customer's data is encrypted. *Control:* before adding the key, match the AWS account, Google Cloud project or Azure tenant in the reply against your own records, or confirm it with a contact you already trust.

**Risk 2: a value that reads a local file.** This one applies to registration through the Admin API. Given a value like `@.env`, the `ant` CLI interprets it as a file name and transmits what the file contains. *Control:* allow only letters, digits, `:`, `/`, `.`, `-` and `_` in key values. A Python check looks like this:

```python
import re

ALLOWED = re.compile(r"[A-Za-z0-9:/._-]+")

def is_acceptable(value: str) -> bool:
    return ALLOWED.fullmatch(value) is not None

print(is_acceptable("@.env"))  # False
```

Passing this check says nothing about ownership, so both controls are needed.

**Risk 3: safety data delivered to the wrong customer.** A linked workspace keeps its customer, and the link can be neither edited nor removed. If an operator points a new customer at an old workspace and user profile, the newcomer's safety data flows to the bucket and key of the original customer. *Control:* never reuse a workspace and its user profile for a second customer.